The earnings command in the equity-research plugin of Anthropic's anthropics/financial-services repository lays out its workflow in four steps. Step 1, "Gather Information", establishes the company and the quarter. Step 2, "Verify Timeliness", checks that the data is the latest. Step 3, "Load Earnings Analysis Skill", builds the report. Step 4, "Deliver Output", hands over the finished DOCX report and a summary.